**Q: Our finance lead expects the rate to go up if we move from Claude Fable 5 to Fable 5.1, since it's the newer model. Is she right?**

A: She isn't. Anthropic priced Claude Fable 5.1 at $10 / $50 per million tokens, which its changelog states is the same as Claude Fable 5. Claude Mythos 5.1, which shipped alongside Fable 5.1 for Project Glasswing participants, carries the same $10 / $50 per million tokens.

The one price movement in the announcement went down: cache reads dropped to $0.25 per million tokens with Fable 5.1 and Mythos 5.1. Cache read prices differ from model to model, so her budget should apply that $0.25 figure to these two models only.